A geology lecturer remembers dismissing a permission pop-up last week while rushing to class. Now he wants Claude to run his rock-sample scripts on his own laptop, and it doesn't.

Claude Science (beta, paid Claude plans) needs permission before it runs code on your own computer. When the Claude desktop app asks whether Claude can use the computer, selecting **Allow for 30 days** lets code run there.

Because the lecturer declined earlier, he grants access through settings instead:

1. Open **Settings > Desktop app**.
2. Turn on **Allow Claude access to this computer**.

A colleague seeing the prompt for the first time can skip those steps and choose **Allow for 30 days** directly.